A small game studio has a ten-step procedure for preparing a build. It sits in a chat thread, and each programmer pastes a slightly different version into Claude Code. The lead wants a single copy that travels with the code.

The answer is a project skill in Claude Code. A skill is a folder with a `SKILL.md` file of instructions that Claude uses when relevant or that someone invokes by name. A project skill is saved in the repository at `.claude/skills/<skill-name>/SKILL.md`, for example:

```text
.claude/skills/prepare-build/SKILL.md
```

It loads in sessions in that repository, where programmers can type `/prepare-build`. The file has to be committed for teammates to get it too; left uncommitted, it isn't shared with them. If the studio also uses a project's cloud threads, it should check separately which of those threads load the skill.